When a founder's own application is to front an agent on Claude Managed Agents, that application takes on the UX duties: a session and a vault for each user, event streaming, output rendering and the display of tool confirmations. The founder writes it, guided by the API map in the build sheet that the interview produces. Anthropic's launch-your-agent skill for Claude Code does not build the application, and it calls this choice the productized option.